**Decision guide: latency-optimized Claude 3.5 Haiku or distilled Claude 3 Haiku (December 2024)**

Two new Claude options entered preview in Amazon Bedrock on December 3, 2024. Anthropic offered them to developers looking for a balance of price, performance and speed, and it assigned each a different kind of work.

**General use cases point to Claude 3.5 Haiku with latency optimization.** This version is powered by Trainium2, an AWS AI chip. Anthropic presented it as the ideal choice for work ranging from code completions to real-time content moderation and chatbots.

**High-volume, repetitive use cases point to distilled Claude 3 Haiku.** This option is produced with Amazon Bedrock Model Distillation, a technique that moves knowledge from a "teacher" model into a "student" model. Claude 3.5 Sonnet serves as the teacher and Claude 3 Haiku as the student. Anthropic said the approach lets customers run sophisticated tasks, with retrieval augmented generation (RAG) and data analysis as its examples, at a fraction of the cost.

**Example prompt-response pairs feed into distillation.** Amazon Bedrock Model Distillation automatically applies different data synthesis methods. At one end of the range it generates similar prompts, and at the other it creates new high-quality responses based on the customer's example pairs.

By Anthropic's categories, a team building a chatbot or a code completion tool would look first at the faster Claude 3.5 Haiku, while a team repeating one data analysis task at high volume would look at distillation. For both options, Anthropic sent developers to the Amazon Bedrock console.